Nine speed ideas went on the whiteboard for a subtitle-translation tool built on the Claude API, and the developer had time to test three. She now owes the studio a write-up. One colleague suggests describing only those three. Another wants all nine listed, plus every tip he found online.

Both suggestions are known ways for a report on Claude API latency work to fail. Describing only the three hides what wasn't tried, so the studio may assume nothing is left. Listing everything pads the report with items that don't matter. One remedy covers both: report the handful of things that bear on the studio's decision, and say plainly which of them are untested. Each change can carry a tag: *measured* (timed, and checked on the project's eval, its quality test), *proposed*, or *quality not checked* (timed at most).